Trigger, context, and steering are the three decisions named as standing behind any Claude Code routine, the feature said to make Claude Code proactive enough to open a pull request before a developer opens their laptop. This set of three comes from the description of a Code with Claude session, the one on building a proactive agent workflow with Claude Code, which lists those decisions among the things its attendees will learn.